Two questions on a whiteboard at a ski resort settle how the lift-maintenance assistant will reach its data. The data is served by a Model Context Protocol (MCP) server, and the developer wants Claude to use it.

First: can the server have a public endpoint? Second: can the network allow inbound traffic from Anthropic's IP addresses? At the resort the answer to both is no, and those are the situations MCP tunnels are meant for: Claude needs an MCP server that can't have a public endpoint, or inbound traffic from Anthropic's IP addresses can't be allowed. The tunnel gives Claude a path to the server over connections that start inside the network.

Had the server already been reachable from the internet, the developer would connect to it directly instead. MCP tunnels are in research preview on Claude Platform and available in Claude Enterprise.